A business head at a lender hears that a data-sharing plan is exempt from state privacy law and tells the team it is cleared. The company's counsel wants a precise way to explain why that doesn't follow.

The use-case-triage skill in the privacy-legal plugin of Anthropic's claude-for-legal repository addresses this reasoning directly. It explains that an activity "exempt" from the CCPA, a state consumer privacy law, under § 1798.145(e) because it is GLBA-covered is still subject to the GLBA restrictions. Its example is § 6802(a)-(c) on sharing nonpublic personal information (NPI).

In the skill's words, "the CCPA exemption does not make the activity lawful; it just moves the governing framework to GLBA." Counsel's next step is the GLBA analysis: the skill tells Claude to research and cite the specific federal provision before continuing the triage.